A customized `/journal-entry` skill in Claude Cowork carries the user's match logic, foreign exchange (FX) policy and journal entry (JE) template. The skill starts out in the Finance plugin and takes on these standards once the user edits it. It can be shared with teammates so that every entity controller runs the same reconciliation, with the same buckets for differences and the same memo format.